An assistant principal often reads lesson plans whose only check on learning is a line about walking around the room. She wants something that tells the teacher when to look and what counts as success.

The Formative Check in the science teacher plan of Anthropic's `k12-lesson-differentiation` skill has two required elements. The first is a mid-lesson checkpoint during the investigation or sense-making phase that names a specific trigger or artifact, for example scanning three notebooks after the observation table is complete. "Circulate and observe" does not pass.

The second is an exit ticket with explicit sort criteria for that lesson's Performance Expectation, the science standard being taught. It states what a student must produce or demonstrate under Got it, Almost there and Needs re-teaching. Generic bucket labels without lesson-specific criteria do not pass.